**My understanding is that the DHS MCP on the Claude marketplace can break a figure down by wealth or by where people live, and isn't limited to national totals. Have I got that right?**

That's correct. Results from the Demographic and Health Surveys (DHS) MCP can be disaggregated, meaning split into subgroups, along four lines: sex, age, residence, and wealth. As for subject matter, the listing says the MCP answers questions on fertility, mortality, maternal and child health, nutrition, family planning, and more, so those named topics are not the full range. The figures come from the DHS Program's public aggregate-indicator API.